Rafael built a workflow in which a Claude Code subagent, a worker started inside a session, asks a question of another session and is supposed to act on the answer. The subagent never saw the answer, and Rafael assumed the message had been lost.

The reply goes somewhere else. When a subagent uses `SendMessage` to contact another session, any reply is delivered to the parent session's conversation and not to the subagent. Claude Code 2.1.248 (August 27, 2026) changed the result of such a `SendMessage` call so that it notes this.

Rafael should therefore look for the response in the parent conversation and let the parent session handle whatever follows from it. A design in which the subagent waits to read the reply itself does not match where Claude Code delivers it.